**My update went through with no error and the response echoes my value back. Does that prove the workspace will get that rate?**

It proves only that the value was stored. The Set Workspace Rate Limits endpoint of the Rate Limits API accepts an override that is higher than the organization's limit for the same limiter type, then enforces the lower of the two. Look at `org_limit` in the response, which shows the organization's value:

```json
{
  "type": "output_tokens_per_minute",
  "value": 900000,
  "org_limit": 800000,
  "source": { "type": "workspace" }
}
```

Here the stored override is 900,000, and the enforced limit is 800,000. Whenever `value` exceeds `org_limit`, the organization's number wins. Changes also take up to about an hour to apply, and the endpoint is not available on Claude Platform on AWS.